The QuickDesign skill gives Claude two ways to find a brand's Facebook page before running `quickdesign spy add`. First, and usually cheapest, Claude scrapes the brand's homepage with `WebFetch` or the `firecrawl-scrape` skill and looks in the page source or footer for a link like this:

```html
<a href="https://www.facebook.com/...">
```

If that fails, Claude runs `WebSearch` for "<brand-name> facebook page" and picks a `facebook.com/<slug>` result whose title matches the brand. Personal pages, fan pages and pages that belong to another entity are skipped.